**Declaring audience and priority for MCP content**

Stating who a piece of content is meant for, and how high its priority is, is already possible in the Model Context Protocol (MCP) specification, yet most implementers don't use the feature. Extending it to tool results and resources might clear up the confusion over visibility that Specification Enhancement Proposal SEP-2200 describes. Deprecation is also on the table should it prove unhelpful. The feature is called content annotations, and the roadmap of 2026-11-16 tentatively hands the question to the Core Primitives Working Group as "primitive annotations."